For a bot that also needs channel lookup, the suggested combination is `ChatbotClient` with `TeamChatClient`. Admin automation calls for a different pair, `UsersS2SAuthClient` with `MeetingsS2SAuthClient`. Both are examples of selecting more than one module client for a single Zoom Rivet app, and both come from the rivet-sdk skill in the partner-built Zoom plugin, which sits in the anthropics/knowledge-work-plugins repository.